**`tool_choice` types `any` and `tool` on the 5.1 models**

`any` and `tool` are two types of the `tool_choice` parameter in the Claude API. At the September 1, 2026 launch of Claude Fable 5.1 and Claude Mythos 5.1, neither type was supported on these models, and each returned a 400 error. The types `auto` and `none` were unchanged. For tool inputs guaranteed to conform to a schema on these two models, use strict tool use or structured outputs.